# How to trim and retune prompts after adopting Claude Opus 4.8

Some instructions written for earlier models can be cut on Claude Opus 4.8, while other behaviors call for new guidance.

**1. Test without forced status messages.** Claude Opus 4.8 keeps users informed during long agentic traces with steadier and better updates. Remove rules like "After every 3 tool calls, summarize progress" and look at the result.

**2. Shape the updates if needed.** Should their length or contents miss your use case, spell out the desired form in the prompt and include examples.

**3. Shorten frontend guidance.** Earlier models were paired with a lengthier snippet from Anthropic's frontend-design skill to avoid generic "AI slop" designs. Claude Opus 4.8 creates distinctive front ends with less. A brief block in `<frontend_aesthetics>` tags works well alongside a variety technique, meaning a concrete design spec or proposed options before building. The block bans Inter, Roboto, Arial, and system fonts, cliched color schemes (purple gradients on white or dark backgrounds in particular), predictable layouts and component patterns, and cookie-cutter design. It requests unique fonts, cohesive colors and themes, and animations for effects and micro-interactions.

**4. Add delegation rules.** Subagents are helper agents that the model launches for parts of a task, and Claude Opus 4.8 tends to launch fewer by default. Explicit guidance steers this. For coding, tell it to skip a subagent for work it can finish directly in a single response, such as refactoring a function it can already see. Tell it to spawn several in the same turn when fanning out across items or reading multiple files.